# Footnotes for a quarterly Claude adoption slide deck

These footnotes suit slides built from the Claude Enterprise Analytics API. Each one heads off a question that an audience is likely to raise.

**Slide: daily active users.** "A person is counted for a day after one chat message in Claude, one Cowork session with tool use or message activity, or one qualifying Claude Code session. A Claude Code session, whether local or remote, qualifies when it is associated with our Claude Enterprise organization and involved tool use or git activity."

**Slide: top connectors.** "The connector usage endpoint normalizes names across sources, so differently spelled entries are merged. The `atlassian` bar covers what was named `Atlassian MCP server`, `mcp-atlassian`, or `atlassian_MCP`."

**Slide: project usage.** "The classic project line leaves out the new projects experience, in which a project is one ongoing conversation coordinated by Claude. A falling classic line can reflect people moving over. An upgraded classic project is archived with its chats, and a new project is created under a separate `chan_` ID. It may be present in both data sets, and nothing in the data links the two IDs."

**Slide: spend.** "Cost and usage data is typically available within 4 hours of use and can take up to 24 hours. Figures for past months may still be revised, because there is no fixed date on which a month's values become final."

For the spend slide, presenters should also know that the cost and usage endpoints apply to usage-based Enterprise plans. On seat-based plans they reflect usage credits only. Those report endpoints are legacy and still supported, and the Usage and Cost Analytics API is the choice for new integrations.